The Download Plugin Version Archive endpoint of Anthropic's Plugins API (Claude Enterprise organizations only) responds with the archive itself as the body, under `Content-Type: application/zip`. The archive is sent as an attachment, and the attachment's filename is derived from the Plugin's name. That filename is not unique, so a client that saves the file should build its own name from the `plugin_id` and `version` IDs that appear in the request path, `/v1/organizations/plugins/{plugin_id}/versions/{version}/content`.